**Q: My app is browser-only with no server. The Claude Console puts browsers under "Public client," so I can choose that and do Sign in with Claude entirely in the browser, right?**

No, that label will lead you astray here. The token endpoint for signing in with Claude (beta) doesn't support CORS, the mechanism that lets browser code call a server on another origin. So although the Console lists browsers under **Public client**, an app that runs only in a browser should not go that route.

Add a back end, a server that you run, and create the OAuth app as a confidential client. That back end authenticates your app with a client secret or with a signed JWT called a client assertion.